**Which user profile mistakes are cheap, and which are costly?**

Mistakes with Claude Platform user profiles, the records whose `uprof_` IDs attribute requests to end customers, differ widely in price. This ranking runs from trivial to permanent.

| Situation | Consequence | What to do |
|---|---|---|
| A create call times out and the SDK retries | One call may yield two profiles | Use only the ID in the response |
| A batch carries a well-formed ID that fails the rest of the check | All of its requests end as `errored` | Read the results, not just the creation response |
| A `passthrough` ID changes mid-conversation | Earlier thinking blocks can be dropped | Hold the ID constant |
| An attached profile needs deleting | The workspace must be archived first | Decide before attaching |

The duplicate costs nothing. The spare profile is harmless and can be deleted.

The batch case costs time. A direct Claude API request with a bad ID returns a `400` `invalid_request_error` immediately, whereas Message Batches checks only the ID's format at creation unless the workspace has a profile attached. The `invalid_request_error` then turns up inside each result.

The conversation case costs context. It concerns profiles whose `access_type` is `passthrough`, such as one for a company that buys API access from you. Introducing that ID, dropping it, or exchanging it for another partway through lets the API remove prior thinking blocks, just as it handles blocks from another account, and the answer is written without that reasoning.

The workspace case includes a step that cannot be reversed. Once a profile is attached to a workspace, deleting the profile requires archiving that workspace, and an archive is permanent.